What does the smallest PHP script for streaming Claude's text contain? It needs two class imports, a request, and a loop that prints each piece of text from events that carry a text delta. With the Anthropic PHP SDK at v0.5.0 or newer, the request is sent by `$client->messages->createStream()`, here asking `claude-opus-5-6` for a limerick with a `maxTokens` of 64000.

```php
use Anthropic\Messages\RawContentBlockDeltaEvent;
use Anthropic\Messages\TextDelta;

$stream = $client->messages->createStream(
    model: 'claude-opus-5-6',
    maxTokens: 64000,
    messages: [['role' => 'user', 'content' => 'Write a limerick']],
);

foreach ($stream as $event) {
    if ($event instanceof RawContentBlockDeltaEvent && $event->delta instanceof TextDelta) {
        echo $event->delta->text;
    }
}
```